**A late tool result from the client**

A slow custom tool may finish after the server has already archived the thread that called it, in a Claude Managed Agents (beta) session running dynamic workflows. The server can then turn the client's `user.custom_tool_result` away. Stopping at that point would abandon the runs still being tracked, so the client's loop records the refusal in a log and moves to the next event. The refusal arrives as a 400, which Python SDK code catches as `anthropic.BadRequestError`.